"The rules written beforehand" is one of two parts that a measured latency search adds to the standard latency-optimization report for a Claude API workload. The search, which weighs many changes on an eval, writes five decision rules down early, at the stage when the baseline (the current setup) is run. This part of the report presents those rules, and alongside them it gives the budget that was approved and the amount that was spent.